**How to Ask, Retrieve and Follow Up with the Databricks Genie Connector**

The Databricks Genie connector on the Claude marketplace lets Claude put natural-language questions to Databricks Genie, which answers from an enterprise's data. It comes with five tools:

- `genie_ask`
- `genie_poll_response`
- `genie_get_query_result`
- `genie_cancel_response`
- `view_ask`

The connector's listing lays out a sequence that uses four of them, described in the steps below.

**Step 1: Ask the question.** Either of two tools submits a question to Genie: `view_ask` or `genie_ask`.

**Step 2: Collect the response.** Asking a question and getting its response are handled by different tools. Once the question has been asked, `genie_poll_response` is the tool that retrieves what Genie has to say.

**Step 3: Fetch the full dataset, if needed.** When the full dataset of a query is required, `genie_get_query_result` fetches it. This step is conditional, and an exchange in which the response is enough can go without it.

**Step 4: Continue in the same context.** A follow-up question is asked by passing a conversation id, the identifier that ties a new question to an existing exchange. With the id passed along, the follow-up is asked in the same context as the earlier question.

The remaining tool, `genie_cancel_response`, belongs to the same set of five but does not appear in this ask, retrieve and fetch sequence.